Following habit from other projects, a developer at a ski resort puts `plugin.json` beside the README at the root of a lift-status plugin and fills its description with 700 characters of marketing copy. The upload to the resort's Claude Enterprise organization is refused.

The Plugins API looks for the manifest, the file that identifies the plugin, at `.claude-plugin/plugin.json`. An upload must contain exactly one, and it must declare a `name`. Its text fields are capped: `name` and `displayName` at 64 characters each, `description` at 500.

Moving the file and shortening the copy satisfies these rules:

```json
{
  "name": "lift-status",
  "displayName": "Lift status",
  "description": "Answers staff questions about lift openings and closures."
}
```

These requirements hold for creating a plugin and for creating each later version. A refused upload returns `400` and stores no plugin or version.